**Q: First time on App Service! I've enabled a managed identity and want an Entra token to trade for Claude API access, but what address does my app actually call?**

Read the address from the environment. On Azure App Service, Functions and Container Apps, the `IDENTITY_ENDPOINT` environment variable holds the URL of the local token endpoint. Send the header `X-IDENTITY-HEADER` with the value of the `IDENTITY_HEADER` variable, and use `api-version=2019-08-01`.

Don't borrow the settings used on VMs. The Azure Instance Metadata Service (IMDS), which VMs and VM Scale Sets use, is not reachable on these three platforms, and it takes a different header and API version. After you have the Microsoft Entra ID token, Workload Identity Federation (WIF) continues with the exchange at `POST /v1/oauth/token` for an Anthropic access token.